Volunteers at a food bank use an assistant on `claude-sonnet-5-6` that registers a donation and then assigns it to a shelf. Too often both requests land in the same Messages API reply, although the second needs the first. The developer considered limiting Claude to one tool per reply, but that would slow the many unrelated stock lookups.

Parallel tool use, where Claude sends several `tool_use` blocks in one turn, can stay on. To reduce dependent calls appearing together in a batch, add this sentence to the system prompt:

```text
Only batch tool calls that are independent of each other.
```

The instruction reduces such batches, so the app should still handle one when it arrives. It can run the calls sequentially and stop on the first failure, returning a `tool_result` with `is_error: true` for any call it didn't run.